**Troubleshooting: no MCP controls appear in Claude for Desktop**

*Symptom:* You built the C# weather server from the Model Context Protocol (MCP) "Build an MCP server" tutorial, but Claude for Desktop shows nothing related to MCP.

*Background:* Claude for Desktop displays its MCP UI elements only when at least one server is properly configured, so begin with the configuration.

**Is the app current?** Testing a server requires Claude for Desktop to be installed, and an older installation should be brought up to the latest version. The installer is at https://claude.ai/download.

**Does the configuration file exist?** MCP servers are set up in `claude_desktop_config.json`. The file may be missing, in which case you create it in a text editor.

**Is the server under the right key?** Entries belong inside the `mcpServers` key, spelled exactly that way.

**On Windows, is the path written with doubled backslashes?** The project path must be absolute, and each backslash appears twice:

```json
{
  "mcpServers": {
    "weather": {
      "command": "dotnet",
      "args": [
        "run",
        "--project",
        "C:\\ABSOLUTE\\PATH\\TO\\PROJECT",
        "--no-build"
      ]
    }
  }
}
```

Substitute your own project location for the placeholder and preserve the `\\` pairs.

**Did you save and restart?** Adding a server ends with two actions: saving `claude_desktop_config.json` and restarting Claude for Desktop.

**Does the server write to the console?** This server uses STDIO transport, where `Console.WriteLine()` and `Console.Write()` corrupt the JSON-RPC messages and break the server. Send logs to stderr or to files instead.